Before recommending Claude to her seminar, a philosophy professor wanted to read the terms that covered the accounts her university had given faculty and students. She searched online for a document with her university's name and found nothing useful. For a Claude for Education plan account, use is governed by the agreement between Anthropic and the university. Claude for Education is a commercial product, and each account is associated with the university's partnership with Anthropic. To learn what that agreement says, the professor should contact her Claude for Education administrator, who is the person users are directed to for its details. She should also not substitute the consumer documents: the Anthropic Consumer Terms of Service and Privacy Policy do not apply to Claude for Education plan use where Anthropic acts as the data processor.